**Inline `tool_reference` blocks versus the system-prompt prefix**

`tool_reference` blocks are the route by which deferred tools (those with `defer_loading: true`) reach Claude 4.5 and later models in the Claude API. The API leaves deferred tools out of the system-prompt prefix. After tool search finds one, the API appends a block like this inline in the conversation:

```json
{ "type": "tool_reference", "tool_name": "get_weather" }
```

It then swaps in the full definition before Claude sees it. Developers write no expansion logic, provided every matching definition is present in the `tools` parameter.